Two kinds of downtime record are counted but kept out of the day's total in the claude-for-manufacturing morning plant pulse. A diagnosis record lacking `safety_flagged` is held out of every ranking, total and price, and the pulse day record counts these in `blocked_safety_unknown`. An outage that has not closed by the end of the day has null minutes rather than 0 and is excluded from the downtime total. The number of such outages is stored in `open_outages`.